**Partial updates under `multiagent_20261001`**

An update that leaves a Claude Managed Agents agent (beta) on the `multiagent_20261001` type changes only what it sends. Omitted settings and fields keep their stored values. A `predefined_agents` list is treated as a whole: sending one replaces the stored list. Every object in the update needs its `type`. The fragment below leaves `subagents` and `advisor` untouched and makes one agent the entire workflow list:

```json
{
  "multiagent": {
    "type": "multiagent_20261001",
    "workflows": {
      "type": "enabled",
      "predefined_agents": [{ "type": "agent", "id": "agent_01Lm4cV8yQ2tNs7XbKdR5h" }]
    }
  }
}
```

This type isn't available on Amazon Bedrock.